Mei's dashboard at a consulting firm crashed while showing how much a consultant had spent so far. The code parsed the figure as a whole number and received `"12050.5"`.

That value comes from `spend_summary` in the response of the Claude API's Approve Spend Limit Increase Request endpoint. This object reports the member's effective limit through the fields `actor`, `amount`, `auto_raise`, `currency`, `period`, `period_to_date_spend`, `scope`, `source` and `spend_limit_id`. The `period_to_date_spend` field is a string in the minor unit of `currency` (cents for USD), and it may carry up to three decimal places because metered usage is not rounded to whole cents. Mei switches to decimal parsing. She also handles two edge cases: the field reads `"0"` when the spend reading is temporarily unavailable, and a `null` `amount` means no limit applies for that row's period, though another period may still cap the member.